Atlassian MCP, a Claude Code plugin for Atlassian Cloud products, automates workflows, and its marketplace listing gives two examples. The first converts meeting notes into Jira tickets. The second turns specification documents into organized backlogs with proper Epic hierarchies, a structure in which an Epic has child tickets beneath it.